**Cache-write and long-prompt pricing keys: which spelling goes where**

Cache-write and long-prompt pricing entries are spelled two ways in Claude Code, depending on where they are set. Underscored names (`cache_write_5m`, `cache_write_1h`, `long_prompt`) belong in the gateway's `pricing.overrides`. Camel-case names (`cacheWrite5m`, `cacheWrite1h` and the Haiku 5.5 key `longPrompt`) belong in `modelPricing`. All six were introduced on December 1, 2026, in Claude Code 2.1.334, and configurations written with the earlier keys continued to work.